**`external_storage.failed` and `external_storage.recovered` don't always come in pairs**

These two events from Claude API organization webhooks (beta) report that a customer-owned storage bucket failed Anthropic's daily check or passed it again. Either one can be missed. An endpoint might therefore get `external_storage.failed` twice in a row, or get `external_storage.recovered` with no `external_storage.failed` ahead of it. Don't rely on them alone: watch for objects arriving in the bucket while you send requests, and catch up on missed events at a regular interval.